An application whose users ask about the same document every twenty minutes has gaps longer than the 5-minute default lifetime of a Claude API prompt cache entry. A one-hour lifetime is available for such a case. The developer sets it on the content block being cached, by giving `cache_control` an explicit time-to-live through the `ttl` field with the value `"1h"`. In the TypeScript SDK the marked block reads:

```typescript
{
  type: "text",
  text: "You are an expert on this large document...",
  cache_control: { type: "ephemeral", ttl: "1h" },
}
```